Frontier-level judgment on only the hard decisions, with a cheaper Claude model handling the rest of an agent loop, sounds like an easy saving. It is worth the cost only if the two models are far apart in capability and the cheaper one really asks for help. Anthropic's coding benchmark gives a reason for caution: the flagship pairing performed about as the cheaper model did when given more effort. A team should therefore run an effort sweep and cost out the stronger model alone before building this design, known as the advisor pattern.